# Five mistaken beliefs about Inference hooks coverage

Claude Enterprise organizations use Inference hooks to get an allow or deny verdict from their own AI security server before Claude acts. Several assumptions about what the feature covers turn out to be wrong.

**"Each laptop needs an agent."** No deployment to user devices is involved. The hook sits on Anthropic's servers, between the client and the model, and treats every governed request the same way in all of the organization's Claude products.

**"Claude's answer is screened too."** It isn't today. In a Cowork request that calls an O365 MCP connector, the checked points are the prompt, the tool call (only when **Validate tool calls** is on) and the tool result. The flow pauses for a verdict at each. The final response returning to the application is not hooked.

**"The server can read our system prompts and images."** Prompt and tool call frames, the payloads the server receives, expose message text, tool calls, tool results and text extracted from attachments. System prompts, raw file bytes and raw image bytes are never in them.

**"Every upload is inspected in full."** File checks are in beta, need **Check files** on, and cover only some uploads on claude.ai. For a covered file, the `file` event fires before the file is stored. Its frame holds metadata and sensitivity labels, and the whole file is included only if an Owner turns on **Send file content**.

**"The file check keeps what it refuses."** A refused upload isn't stored. After any verdict, the check retains neither the file nor its frame, and its own records contain no file name, label or content.